With one evening left before a moot court practice round, Sofia has a long list of citations in her study notes and not enough time to pull every case. She needs a way to decide which ones to check first.

Her notes came from the law-student plugin in Anthropic's claude-for-legal repository, which tiers its citations so that verification time goes where it matters. A citation that came from the model's knowledge or from web search is tagged `[verify]` or `[verify-pinpoint]`. Those should be checked against a primary source before anyone relies on them. A citation retrieved through the plugin's research connectors, CourtListener or Descrybe, is tagged with its source and can be traced back. Sofia should start with the `[verify]` and `[verify-pinpoint]` citations and confirm each against a primary source before she relies on it.